**Q: New to this. My team gave me an LLM gateway URL and a key. Can I check that they work before I start Claude Code?**

Yes. Send a one-token request straight to the gateway's `/v1/messages` endpoint, with `curl` in Bash or Zsh or `Invoke-RestMethod` in PowerShell. Claude Code isn't involved yet, so a failure points at the gateway rather than your configuration.

The test commands read shell variables, so export them first, even if the values are already in a Claude Code settings file. In Bash or Zsh:

```bash
export ANTHROPIC_BASE_URL=https://llm-gateway.example.com
export ANTHROPIC_AUTH_TOKEN=sk-gateway-key
```

A response containing a `content` field means the gateway is reachable and the credential works.